**Enforce verdicts** acts as the pause control for Inference hooks in Claude Enterprise, which hold requests until your AI security server allows or denies them. After you switch it off, all checks end within about a minute and the server receives nothing further. Any request already in flight completes under the setting that applied before. The pause lasts until you switch it on again. Automatic recovery exists only for trips of the circuit breaker, the mechanism that stops enforcement after sustained server failures, so it never undoes a manual pause.